`vault_ids` is an optional array of strings in the body of `POST /v1/deployments`, the beta Claude API endpoint that creates a Managed Agents deployment. Each string is the ID of a vault holding stored credentials, and the agent can use those credentials during the sessions created from the deployment. The array accepts a maximum of 50 vault IDs.

```json
"vault_ids": ["<vault_id_1>", "<vault_id_2>"]
```